**Message thread or full history: how the Go tool runner carries a conversation**

By default, a tool runner in the Anthropic Go SDK, the beta helper that loops between Claude and your tools, holds the conversation in a message thread. In that mode `System` and `Tools` stay fixed from the start of a run to its end. A program that wants the entire history sent on each request, or that needs to alter `System` or `Tools` mid-run, has to opt out of the thread at creation time. The option for this is `DisableThread`.

```go
runner := client.Beta.Messages.NewToolRunner(tools, anthropic.BetaToolRunnerParams{
	DisableThread:        true,
	BetaMessageNewParams: params,
})
```